A newly promoted engineering director at a logistics firm wants to hear how heads of engineering at other companies are reorganizing their teams now that AI does part of the work. She would prefer to hear it from the leaders themselves.

Office Hours with Boris Cherny, a series on claude.com, is made of those conversations. The host, Boris Cherny, created Claude Code at Anthropic. In the series he talks with technical leaders about what is changing for their teams, covering how they build with Claude Code, organization design, and the shifting workflows that come with working with AI. Guests include leaders from Uber, Salesforce, Shopify, Stripe, Ramp, Spotify and DoorDash. The series is at claude.com/office-hours.